**Q: Suppose performance can't be computed for a day. The claude-for-manufacturing pulse day record would just plug in 1.0 so OEE still has a value, wouldn't it?**

No. The contract says "Null is not 0, and a missing component is never 1.0." A component that could not be computed is stored as null, and `oee` then becomes null as well.

The pulse day record stores `oee` as the site-level figure for the day, a number from 0 to 1 or null, alongside its components `availability`, `performance` and `quality`. `quality` is also 0–1 or null. `availability` may exceed 1 on unscheduled overtime, and it is never clamped.